After a round of tests on past incidents, Hannah, a platform team lead, wants more than a score. For every miss she wants to know which incident it was and what to change.

Phase 3 (Validate) of the `oncall-setup` skill in Anthropic's oncall-kit produces that record. After Claude's diagnoses of held-out incidents have been graded, the skill has it write `eval/replay-results.md`. The file contains the table of grades and a link for each incident. For every diagnosis graded ❌ (wrong) or 🚫 (harmful, meaning it would have misdirected mitigation or paged wrongly), it also contains the playbook change that would have prevented the error, written as a proposed diff. Hannah can read those diffs at the phase's gate, where the skill treats reviewing each miss and its diff as the gate's real content.